Before comparing prompts for a home-brewing app that scales recipes through the Claude API, its developer fed each stored answer into the scoring script. All of them passed, so she declared the answer key correct.

That run covers one of two separate checks in an eval audit. The first asks whether a reference solution exists and passes: each case should ship with at least one gold (reference) answer that the grader accepts, which is spot-checked by running the reference through the grader. The second asks whether the labels are right, and it means sampling ten cases and independently re-deriving the expected answers. A wrong answer can still pass a grader that was built around it. She picks ten recipes, recalculates the malt and hop quantities by hand without looking at the key, and then compares. Wrong labels cap measurable accuracy for reasons unrelated to the model.